**Q: The Auth tab in the MCP Inspector TUI shows my token's issuer and audience, so that means the Inspector has validated the token, right?**

No. The **Auth** tab (key `a`) in the MCP Inspector TUI, its terminal interface, decodes the access token's claims but does not verify them. Claims are the fields carried inside the token, and the tab shows the issuer, audience, subject, scopes, and the issued-at and expiry times relative to now.

That display tells you what the token says about itself, for example which audience it names or how long remains until it expires. It is not proof that the token is valid. The claims appear in addition to the authorization status, client registration type, client ID, granted scopes and access token.